**My agent uses tools and extended thinking. Do I fold all that into the assistant turn when saving eval traces?**

Tool activity gets separate entries. In a `traces/<id>_rep<k>.json` file from the `/claude-api build-eval` layout for Claude apps, every tool call is its own `{role: "tool_call", name, content}` turn, with the pretty-printed arguments as `content`. Every tool result is a `{role: "tool_result", content}` turn.

Extended thinking goes in the optional `thinking` field, on whichever assistant or `tool_call` turn the thinking preceded. Below, the thinking led to a tool call, so it is stored there:

```json
[
  {"role": "tool_call", "name": "get_quote",
   "content": "{\n  \"symbol\": \"AAPL\"\n}",
   "thinking": "Need the current price."},
  {"role": "tool_result", "content": "{\"price\": 187.42}"}
]
```